**From 150 pilot users to thousands**

A pilot of 150 people, led by executives, was the validation step that preceded a Claude rollout to thousands of users at one North American retail services company. More than 50 business unit champions were activated as well, building Claude solutions across finance, retail merchandising and other functions. Anthropic's customer case study attributes both results to Advantage Solutions.